Anthropic's eligibility list, whose ID starts with `elst_`, is what a platform on Amazon Bedrock checks before onboarding an end customer to Enterprise Frontier Safeguards (EFS), the feature that keeps retained Claude prompts and responses in customer-controlled storage. To keep access working, the platform uses the newest list for each new end customer. A second ongoing duty covers customers who are already onboarded: the platform tracks the approval status of each one.